A museum curator is planning an exhibition on regional textiles. Over two years she and her assistants have left notes on lenders, dyes and weaving techniques across many separate pages of a shared Notion workspace. She wants one organized write-up instead of reading every page and stitching the findings together by hand.

For scattered material like hers, the Notion Memory plugin in the Claude marketplace includes the notion-research-documentation skill. The plugin's listing describes three steps. The skill searches across the user's Notion workspace, synthesizes findings from multiple pages, and creates comprehensive research documentation. That documentation is saved as new Notion pages, so the curator's write-up would sit in Notion, where her team already works. The skill comes bundled with the plugin, which she can get through the "Add to Claude" link on its marketplace page.